The Tella connector covers library organization as well as editing. Tella is a tool for recording and sharing videos, and the connector brings a user's whole Tella library into Claude. From there, the user can search videos and manage playlists, tags, chapters and thumbnails. The Claude marketplace listing groups these abilities under the key feature "Organize your library."